**An `agent.custom_tool_use` event showed up in my Claude Managed Agents stream. That's my cue to execute the function right away, yes?**

Not automatically. The `agent.custom_tool_use` event tells you that the agent invoked a custom tool, meaning one you defined on the agent with `"type": "custom"`. In the Python SDK, `event.name` holds the tool's name and `event.input` holds its arguments:

```python
import json

for event in stream:
    if event.type == "agent.custom_tool_use":
        print(f"Custom tool call: {event.name}")
        print(f"Input: {json.dumps(event.input)}")
```

The event's `evaluated_permission` decides whether your client runs the tool, so read it before you execute anything. When its value is `"allow"`, run the tool and send the output back in a `user.custom_tool_result` event whose `custom_tool_use_id` is `event.id`.